**We jumped several versions, from 0.16.x, on self-hosted Claude Managed Agents. What gets harder if we have to go all the way back?**

Three limits apply to 0.16.x or earlier:

- **Sessions:** After a redeploy, sessions that the new release served can fail or end, and they can lose their `/workspace` files.
- **Settings:** These releases don't start with `limits.max_event_read_bytes` or `limits.max_model_request_bytes` set, so don't copy either value into the old files.
- **Google Kubernetes Engine:** If your sandboxes run on GKE, return only while the cluster is still on GKE 1.35. That condition holds for a redeploy and for a backup restore alike.

The restrictions for 0.17.0 and earlier and for 0.18.0 and earlier also cover this target.